Claude Opus 5 served as the judge when Anthropic scored a single Claude Opus 5.5 agent on Humanity's Last Exam with the time-matters sentence and elapsed-time clock (a marker like `[elapsed 252s]`). By its grading, the score showed no clear change: 0.9 points lower, with a 95% interval from 2.5 lower to 0.7 higher. A second grader, Claude Opus 4.6, put the score 1.9 points lower, with an interval of 0.2 to 3.7 lower. The runs took place on the Claude API on September 24, 2026.